"Where do I get the files?" asks a contractor who joined a veterinary scheduling company on Monday. His task is to run Claude agents on the company's own server, and a colleague mentioned that someone arranged this months ago.

He needs access to self-hosted Claude Managed Agents, and there are two routes. If he belongs to a Claude Console organization that already has access, he signs in to the Claude Console at https://platform.claude.com, switches to that organization, and reloads the self-hosted getting-started page. If his organization doesn't have access, the request goes to its Anthropic account team, which handles both access to self-hosted Claude Managed Agents and access to the release archive download.

A coding agent that helps him with setup can't fetch the archive for him. Only he can download it, and he then tells the agent where it is.